**Our IT team needs about two weeks to add DNS entries. Will the record that I copied for my Linked billing app still work by then?**

Yes, provided they finish within 30 days of when the Claude Console first displayed it. Until the TXT record expires, the Console gives you the same one each time.

While the domain reads **Not proven**, the DNS change hasn't taken effect, which can take up to 48 hours. Close the dialog box and return later. If you were publishing, click **Publish app** again, and if you were changing a live app, repeat the same edit. Should **Check** say that the record has expired, click **Get a new record** and have that one added. Linked billing is in beta under Claude Platform OAuth.